# From request logs to a prompt cache setting

Suppose an agent on the Claude API logs 400 turns, and 24 of them follow a gap that outlasts the 5-minute prompt cache. That is a paused share of 6%.

**Step 1: compare with the break-even.** The break-even is the paused share at which the 1-hour cache and the 5-minute cache cost the same. In Anthropic's 20-issue triage job it was about 3.3% on Claude Sonnet 5, 3.1% to 3.2% on Claude Opus 5.5, and about 3.1% on Claude Sonnet 5.5. A 6% share is above all three, which points away from the plain 5-minute setting.

**Step 2: check where the pauses fall.** Those figures are medians across sessions, computed from context size at each turn. Session costs on Claude Sonnet 5, with cache reads at $0.20 USD per million tokens, show the effect:

| Turns paused | 5-minute | 1-hour |
| --- | --- | --- |
| None | $0.60 | $0.70 |
| 5% | $0.69 | $0.70 |
| 10% | $0.99 | $0.71 |

The 5% row tied because those pauses landed on small prefixes.

**Step 3: consider keep-alives by model.** A keep-alive request is sent during a pause to refresh the 5-minute cache; Anthropic's cost measurements used `max_tokens: 1`. On Claude Sonnet 5 and Claude Opus 5, choose the 1-hour duration. On Claude Opus 5.5, with 5% and 10% of turns paused, keep-alives cost 8% to 13% less than the 1-hour cache at the default `medium` effort and 10% to 18% less at `high`, or about 10% to 15% less with between-session noise removed.

**Step 4: rule out constant pauses.** When every Claude Opus 5.5 turn followed a pause, keep-alives cost 4% to 6% more at 6 minutes, 9% to 10% more at 20, and 56% to 58% more at 45.